Reviewing a pull request for her company's main invoicing product, Rosa notices that a senior colleague tested a new Claude API prompt on three sample invoices and marked it done. He is a careful engineer, so she is puzzled.

The pattern is a common trap, and engineers of every kind fall into it. It is natural to write a prompt for a serious application and test it only once or a few times, because developers tend to underestimate how many edge cases real users will encounter. Three invoices felt sufficient to him for exactly that reason.

Rosa can ask for prompt evaluation, which measures a prompt's effectiveness with automated testing. In practice that means running the prompt through an evaluation pipeline to score it across a broader range of test cases, then iterating on the metrics before merging.